**"A vault is where secrets are supposed to live. Isn't my Claude key fine there?"**

*Six years in infrastructure taught me that a secret in a vault is a solved problem. My reviewer still flagged a Claude API key saved as a Managed Agents vault credential. Is she wrong?*

She's right. In Claude Managed Agents (beta), vault storage doesn't exempt a Claude API key from the cleanup for `limited` cloud sandboxes. If the key belongs to the session's organization (the one that runs the session) or to an organization on its trusted list, move the calls that use it out of the sandbox and remove the key. One caution: don't archive or delete a vault or vault credential from inside the sandbox to replace it. Make calls that save vault credentials from your own machine, CI, or servers.